"Once the script finishes, is everything gone?" A new engineer on a pub trivia app asks this during a code review. The app lets Claude write a small program that calls a scores tool for each team and builds the league table.

The feature behind that design is programmatic tool calling on Claude Platform, and the answer is no. Claude's program runs in a code execution container, and because the feature is built on those containers, data is retained for up to 30 days. Programmatic tool calling is therefore not eligible for zero data retention, abbreviated ZDR.

The reviewer adds two lines to the team wiki beside the setup steps. The first records that the feature needs the code execution tool at version `code_execution_20260120` or later. The second records retention of up to 30 days and no ZDR eligibility.